Expecting an afternoon of package installs and trust-store commands, a developer at a fitness-class scheduling app blocks out time to get the office proxy's root certificate into the containers for an MCP tunnel in Claude Enterprise.

The job takes a four-line Dockerfile. Save the forward proxy's certificate authority (CA) certificate as `forward-proxy-ca.crt` in an empty directory, in PEM format with no private key and no other CA, and create this file beside it:

```dockerfile
# check=skip=InvalidDefaultArgInFrom
ARG IMAGE
FROM ${IMAGE}
COPY --chmod=644 forward-proxy-ca.crt /etc/ssl/certs/forward-proxy-ca.crt
```

The base image arrives through the `IMAGE` build argument, so this one file serves both `tunnel-gateway` and `tunnel-client`. Pass a published image by the digest you verified, using `--build-arg IMAGE=`. Build only the images whose connections the forward proxy inspects, since trusting its CA lets the forward proxy read tokens.